When a Genspark user sees AI slides, an AI spreadsheet or an AI document, the final artifact was produced by code that Claude generated. That is one of two central roles Claude plays; the other is running the agent loop, the step-by-step process of deciding what to do next in a task. Other frontier models handle other jobs, because the system was designed to be model-agnostic. Anthropic's customer story identifies this system as Genspark's Super Agent, launched in early 2025.